**The next step after single prompts in Claude Code**

Some developers give Claude Code one prompt at a time and would like workflows that run longer, need less supervision and extend across a team. If they also know the basics of Git and the command line, they meet every prerequisite of the Claude Academy course aimed at that move, which is Claude Code in Action.